The bug reports at a small design-software shop arrive as long chat conversations, and the office's product manager is tired of copying them into a separate AI window and pasting the answers back. He wants an assistant that works inside the conversation itself. Claude Tag, Anthropic's agent for team channels, is built that way. At Firecrawl, a startup that brings live web information into AI tools, the team uses it by tagging Claude into the Slack threads where its work already happens. Claude Tag reads the whole Slack thread, so the earlier discussion is available to it, and it posts its work back into that same thread. Teammates can then see what Claude is doing and steer it there.